"Session Join Pattern" is an example document in the partner-built Zoom plugin, which lives in Anthropic's `knowledge-work-plugins` repository on GitHub. It belongs to the Windows part of the plugin's video-sdk skill, at `partner-built/zoom-plugin/skills/video-sdk/windows/examples/session-join-pattern.md`. Its main content is a C++ file, `main.cpp`, presented as complete working code that initializes the Zoom Video SDK and joins a session. That program defines a delegate class for callbacks, a config loader, setup and join functions, a cleanup routine and a `main()` function.